**A tutorial I followed sends `anthropic-version: 2023-06-01`, so I figured that's the current Claude API version. Is it?**

It's an earlier one. The Claude API has three versions, each named by a date:

- `2023-01-01`, the initial release
- `2023-06-01`, which brought a new streaming format
- `2026-10-21`, the latest

Anthropic recommends using the latest version whenever possible, which means this header:

```
anthropic-version: 2026-10-21
```

Check the tutorial's code before switching, since `2026-10-21` changed some behavior. For instance, it removed `temperature`, `top_p`, and `top_k` from the Messages API, and sending any of them returns a 400 error. One platform exception applies as well: on Amazon Bedrock, `2026-10-21` is available only for Claude 4.7 and later models, and earlier models there should keep the version already in use.